**Need Go code: upload a PDF to Claude with an expiry, then print when it expires.**

Call `client.Files.Upload` from the Anthropic Go SDK (1.65.0 or later, no beta header) and set `ExpiresInSeconds`, wrapping the number in `anthropic.Int`. This Claude Files API example uses 86400 seconds, which is one day:

```go
report, err := os.Open("report.pdf")
if err != nil {
    log.Fatal(err)
}
defer report.Close()

temporary, err := client.Files.Upload(ctx, anthropic.FileUploadParams{
    File:             anthropic.File(report, "report.pdf", "application/pdf"),
    ExpiresInSeconds: anthropic.Int(86400),
})
if err != nil {
    log.Fatal(err)
}
fmt.Println(temporary.ID, temporary.ExpiresAt)
```

On the returned metadata, `temporary.ID` holds the file ID and `temporary.ExpiresAt` holds the expiry time. The last line prints both values.